# Questions and answers: usage tracking, updates and import in Claude Desktop

**Does the token cap include work done by subagents?**
Yes, from Claude Desktop v19.9903.0 (2026-12-10). That release changed the managed key `inferenceMaxTokensPerWindow` to count the whole output of each model call while Claude is working, subagents' calls among them.

**Where do usage tags go?**
The MDM key is `usageTags`, a beta key of type `object[]`. It was added in v18.57950.1 (2026-12-08), whose release notes also cover 18.57950.0. In JSON for a local file or bootstrap configuration, it belongs to the `otlp` object:

```json
{
  "otlp": {
    "usageTags": [
      {
        "name": "<string>",
        "values": ["<string>"],
        "required": "<boolean>"
      }
    ]
  }
}
```

**Which key sets the auto-update hold while Claude is in front?**
That is `autoUpdaterIdleRestartHours`, an integer, written in JSON as `autoUpdate.idleRestartHours`. It appeared in the v18.57950.1 notes.

**How are Live Artifacts allowed?**
The boolean `liveArtifactsEnabled` does it, and its JSON path is `artifacts.liveEnabled`. It belongs to the same release.

**Did 18.57950.0 have the project coordinator key?**
No. Some computers received 18.57950.0 first, but the boolean `projectCoordinatorEnabled` (JSON `workspace.projectCoordinatorEnabled`) was new in 18.57950.1.

**Can the import prompt be kept hidden while import stays on?**
Set `claudeAiImport.bannerBehavior` to `off`. Release v18.57950.1 changed what happens without a value: with import on and the key unset, Claude showed the prompt upon finding earlier sessions on the device.